The team behind a game studio's bug-triage bot wants the bot's prompt and tool list reviewed like any other code change. Today one person runs a script by hand and pastes the resulting identifier into chat.

With Claude Managed Agents (beta), the agent, meaning the persisted configuration of model, system prompt and tools, can be defined as a version-controlled file. The `ant` CLI syncs it:

```
ant apply
```

This command records the agent's ID in `claude-lock.json`. At runtime, each triage run loads the ID from there and calls `sessions.create()` to start a session, one run that references the agent. The runtime code contains no `agents.create()` call.

Later changes follow the same path: edit the file and re-run `ant apply`. An update made outside the files makes the next `ant apply` refuse to run.